The quarter closes in three weeks, and Lucía, a sales team lead, suspects several prospects have stopped moving at the same point in the pipeline. Her workaround is exporting a CRM report to a spreadsheet and working out dates by hand.

Claude Tag can produce that list inside Slack. A deal is a sales prospect tracked in a CRM like Salesforce or HubSpot, and Lucía can ask about deals at a specific stage by posting in the deal channel:

```text
@Claude which deals are stuck in stage 3, and how long has each been there?
```

The reply appears in the thread and lists the deals stuck at the stage she named, along with how long each has been there. To check a different point in the pipeline, she names a different stage. The channel needs a Go-to-market connection, since that is what pulls the deal records.